**Q: Does a Claude Fable 5.2 advisor only pair with a Claude Fable 5.2 executor? Also, we print the advice text in our debug logs.**

The pairing isn't limited that way. With the advisor tool, which is in beta, every executor model accepts `claude-fable-5-2` as its advisor. You can keep your current executor, the model doing the main work, and set only the `model` in the advisor tool definition to `claude-fable-5-2`.

Your logging needs attention, though. A Claude Fable 5.2 advisor returns its advice encrypted, so review any code that reads the advice text, including those debug logs, against the advisor tool's result variants before you switch.